**Does Claude's OpenAI-compatible endpoint accept the `authorization` header?**

*My proxy forwards the OpenAI SDK's auth header as is, and a colleague insists that Anthropic will ignore it.*

Your colleague is mistaken: the Claude API's OpenAI SDK compatibility layer fully supports the `authorization` header. What must change is the key. Replace the OpenAI key with a Developer API key from the Claude Console, as in this Python client:

```python
import os
from openai import OpenAI

client = OpenAI(
    api_key=os.environ.get("ANTHROPIC_API_KEY"),
    base_url="https://api.anthropic.com/v1/",
)
```

One extra header is sometimes needed. If the key is a personal or service account key scoped to the organization, also send `anthropic-workspace-id` on every request, for example as a default header on the client.